`anthropic_organization_user` is a data source in the Anthropic Terraform provider, and it reads information about a User in an Anthropic organization. The provider manages an Anthropic organization and Claude Managed Agents resources as code. Its only official source address is `anthropics/anthropic`. The provider is in public beta, and Anthropic warns that breaking changes may require updates to a configuration as development continues.

```hcl
data "anthropic_organization_user" "example" {
  user_id = "<ID of the User>"
}
```